**I tested thinking off with Claude Opus 4.7 on the Claude API. Foundry on Azure should match, correct?**

Not for that model. On Microsoft Foundry (hosted on Azure), the Messages API turns off thinking on Claude Opus 4.8, Claude Sonnet 5 and Claude Haiku 4.5, and Claude Opus 4.7 isn't among them.

Three further models qualify on the Azure-hosted offering, each only at `high` effort or lower. For Claude Opus 5 and Claude Haiku 5.5, set `thinking.type` to `disabled`. For Claude Sonnet 5.5, set it to `between_tools`.

Check which Foundry offering you use, because Microsoft Foundry (hosted on Anthropic) shares the Claude API's longer list, which includes Claude Opus 4.7.